**Inherited gateway variables in Python Agent SDK programs**

A Python Agent SDK program keeps the parent process's environment even when it supplies extra variables. If the parent already defines the address and credential of an LLM gateway, the proxy that sits between Claude Code and the model provider, those values reach the spawned Claude Code process with no copying step. TypeScript needs a `process.env` spread for the same result. Python doesn't, because the `env` argument of `ClaudeAgentOptions` is merged over what is inherited:

```python
options = ClaudeAgentOptions(
    env={
        "ANTHROPIC_BASE_URL": "https://llm-gateway.example.com",
        "ANTHROPIC_AUTH_TOKEN": os.environ["GATEWAY_KEY"],
    }
)
```